Long-running agents often need new instructions, different tools or a smaller context partway through. Editing past messages for this risks the Claude API 400 `Invalid signature in thinking block` on Claude Opus 5.6, Sonnet 5.6, Fable 5.2 and Mythos 5.2 (every account) and on Claude Opus 5.5, Sonnet 5.5, Haiku 5.5, Fable 5.1 and Mythos 5.1 (preserved thinking). The agent can instead add `role: "system"` or tool-change messages mid-conversation, use turn-scoped `clear_at` reminders and never delete them, and rely on server-side context editing or summary-only compaction. The result is an append-only transcript.